# Decision guide: propose a move, qualify it, or stop

In Anthropic's Claude for Manufacturing plugin, the daily-production-report skill may draft a schedule move in response to a significant exception. The rules in its `reschedule-scope.md` file can be read as a sequence of questions. The proposal depends on two inputs: the schedule export, and changeover or routing data.

**1. Are the schedule export and routing data both available?**
If so, propose the move, fully traced.

**2. Is the schedule export available without routing or changeover data?**
Still propose the move, and state that changeover time was not accounted for.

**3. Is neither available?**
Offer no move. Report the exception together with its impact on commitments, and say that the move was not proposed because the schedule data was not available. This follows the plugin's shared file `absent-is-not-zero.md`. Leaving the proposal out in silence is ruled out, since a reader would take the gap to mean "nothing needed to move."

**4. Do several exceptions each need a move, and do those moves interact?**
Moves are proposed per significant exception, never for the day as a whole. When they interact, say so and stop, without composing them into a schedule. The reference file offers this wording:

> "These three exceptions all want cell B. Individually each move works; together they conflict, and untangling that is a scheduling decision rather than something I can check. Here are the three moves separately, with the conflict named."

**5. Should the move be entered into a system?**
No branch leads there. Any proposal is drafted for the scheduler and is never applied. The skill's work is limited to reporting, pricing and proposing, and nothing is written to a system of record.